**A wait before thinking summaries when streaming Claude Sonnet 5.6**

If a streaming interface showed thinking summaries during reasoning on Claude Sonnet 5.5 but sits waiting on Claude Sonnet 5.6, the cause is a change in how `display: "summarized"` delivers them. Claude Sonnet 5.6 holds each summary until its reasoning finishes instead of sending it along the way. Only the summary is delayed like this, since the rest of the response is still streamed. Clients need two adjustments for that gap: give the user some sign of progress, and make sure the wait doesn't trigger a timeout.